The pyvar-arch-compute skill, part of the Pyvar Arch Compute plugin in the Claude marketplace, explains how the compute workers of the pyvar codebase are built. Among the topics its description names are the Monte Carlo kernel that uses Numba, GARCH fitting done with SciPy, and task dispatch handled by Celery.